Three slash commands come with Ory's plugin for Claude Code. Two of them share the `local` prefix, `/local-down` and `/local-up`, and the third is `/temporal-up`. They belong to the Ory Agent Plugin, which the Claude plugin marketplace describes as offering scaffolding skills, a local Ory instance, and authentication, authorization, and audit on every tool call.